The first message you send in a local Code session determines what its branch is called, as of the Claude Desktop release dated 2026-07-07. Earlier versions assigned a random adjective-noun pair. Version 1.19367.0 replaced those pairs, for local sessions, with descriptive branch names.